A fund administrator wants a second opinion on wallet balances recorded in TRES Finance, including funds placed in DeFi protocols, and needs a document to hand to a manager afterwards.

The TRES Finance plugin for Claude Code includes `tres-asset-balance-validation`, a skill that validates wallet balances in TRES Finance against DeBank. The comparison covers both token balances and DeFi protocol positions. The skill generates two deliverables, an interactive HTML report and a PDF. They use six status badges: match, minor, major, missing, untracked and position. The administrator can explore the results in the HTML report and pass the PDF along to the manager.